A startup founder who handles his own finances has just finished adding wallets to Tres Finance from Claude Code. He doesn't know what to type to bring in their blockchain data and suspects that he needs an exact command.

Ordinary wording is enough. The `tres-data-collection-commit` skill in the TRES Finance plugin is meant to trigger on any request that mentions "commit", "collect", "data collection", "pull data", "fetch on-chain data", "sync wallets" or "refresh balances". It is also meant to trigger when a user has just finished uploading wallets and is ready to bring in on-chain data.

The skill's example phrases include "Run the commit", "Pull balances for everything" and "Sync my wallets". Any of these should start the flow for a Commit, which is Tres Finance's term for pulling on-chain data for onboarded wallets.